"What exactly does this bar measure?" A product manager at a catering company points at the top-level bar in a trace of the menu-quoting agent. She wants to label it "time to finish the quote" on a dashboard.

That label would sometimes be wrong. The agent runs on Claude Managed Agents with async tools, a beta enabled by the header `managed-agents-2026-04-01`, and the bar is an OpenTelemetry turn span. A turn span covers one period during which the status is `running`. That period isn't necessarily the whole turn: if the turn goes idle at `requires_action`, it has more than one turn span, and any single one shows only part of the work.

An accurate label for the bar is "one running period." To describe a complete quote, the developer must take all of the turn's spans into account.